**`global.` and geographic profiles for new Amazon Bedrock sessions**

`global.` models ranked second as a starting choice after Claude Desktop v19.39161.7 (2026-12-21). On third-party deployments, the release made new Amazon Bedrock sessions start on a current model with a geographic profile, such as `eu.`, before a model that has only `global.`. The rule applied when the session had no saved model, `inferenceModels` (the administrator's model list) was unset, and the app received AWS's model list. Starting on a `global.` model requires placing it first in `inferenceModels`.